**Someone in our Claude Enterprise org belongs to a group with a limit, has a seat tier with a limit, and now I've set a personal one too. Which wins?**

The personal one. A per-user override, which you create in the Spend Limits API with `POST /v1/organizations/spend_limits`, pins the member to that specific spend limit regardless of what they would otherwise inherit from their group, their seat tier or the organization-wide default. To confirm it took effect, read `GET /v1/organizations/spend_limits/effective` and find that member's row. Its `source` field, which names the level the limit resolved from, shows `user` for an override. Creating the override needs an Enterprise Admin API key with `write:spend_limits`, and the check needs `read:spend_limits`.